**Our company has a BAA with Anthropic plus Legacy ZDR. Can I mark our existing org as PHI-free and enable Enterprise Frontier Safeguards there?**

Don't. When a company has both a Business Associate Agreement (BAA) with Anthropic and Legacy Zero Data Retention (ZDR), it should use Enterprise Frontier Safeguards (EFS) in a new organization. Do not confirm that your current organization is free of protected health information (PHI). That applies to both channels: the Verification Portal and your Anthropic account team.

As background, accepting the terms on Claude Platform grants EFS access only to organizations that don't process PHI, BAA or not. Offering EFS to customers you serve Claude to, with safety data in your bucket or theirs, is in beta.